The anthropic-sdk-typescript repository uses pnpm as its package manager. Its contributor guide, `CLAUDE.md`, says to run the format script before pushing:

```sh
./scripts/format
```

In CI, the `detect-breaking-changes` job checks out the generated tests from the base and runs `./scripts/lint` to see whether those tests still type-check against the contributor's branch.